**Finding out which extensions an MCP server offers**

Because Model Context Protocol (MCP) extensions are opt-in on both ends, a client that has implemented, say, Tasks (`io.modelcontextprotocol/tasks`, for asynchronous execution of long-running operations) still needs to confirm that the server supports it before using it. The answer is in the server's `extensions`, and the client reads that value from the response the server returns for `server/discover`. Without a matching server declaration, the client does not use the extension.